A developer of a language-tutoring iPhone app has blocked out a week to write a device verification handshake and a timer that refreshes expired credentials before the app calls Claude.

He can drop that work. App Attest authenticates iOS and macOS apps to the Claude API, and the Claude for Foundation Models Swift package (in beta) carries out its flow automatically. The first time the tutoring app uses Claude on a given device, three things happen:

1. The app asks Anthropic for a challenge.
2. It attests the device with Apple's `DCAppAttestService`.
3. It trades the verified attestation for an access token.

When a token expires, the package requests a new one. The developer therefore writes no attestation code and no refresh timer.